# Self-test: MCP connector versions and beta headers

Answer each question before reading on. All of them concern the MCP connector, the beta feature that links Claude's Messages API to remote Model Context Protocol (MCP) servers.

**1. A codebase sends `mcp-client-2025-04-04`. What is that version's status, and which header does the migration move to?**

It is deprecated, and the migration guide moves requests to `mcp-client-2025-11-20`. The old version is recognizable by a `tool_configuration` object nested in each `mcp_servers` entry.

**2. Rewrite the tool setting in this deprecated entry.**

```json
{"type": "url", "url": "https://mcp.example.com/sse", "name": "example-mcp",
 "tool_configuration": {"enabled": false}}
```

Remove `tool_configuration` from the server entry and add an MCPToolset, the object in the `tools` array that now configures a server's tools. The boolean `tool_configuration.enabled` maps to `default_config.enabled`.

```json
{"type": "mcp_toolset", "mcp_server_name": "example-mcp",
 "default_config": {"enabled": false}}
```

**3. How many header values are listed for the Claude API?**

Three: `mcp-client-2026-11-21`, `mcp-client-2026-09-15` and `mcp-client-2025-11-20`. A request needs one of them. Claude Models on Google Cloud (Anthropic managed) has the same three.

**4. True or false: `mcp-client-2026-09-15` is also a listed header on Claude Platform on AWS.**

False. Claude Platform on AWS and Microsoft Foundry require `mcp-client-2026-11-21` or `mcp-client-2025-11-20`.

**5. Which values could one application send unchanged to all four platforms?**

`mcp-client-2026-11-21` and `mcp-client-2025-11-20` appear in both lists, so either is a listed header on the Claude API, Google Cloud (Anthropic managed), Claude Platform on AWS and Microsoft Foundry.